Lucía writes retry logic for a translation agency's document pipeline. When an agent's environment fails to come up, her instinct is to resend the opening message so that the job is not lost. Her sessions pull manuscripts from S3, and she wonders whether a resend is needed.

For sessions on the beta Claude Managed Agents API for Amazon Bedrock that have an `s3_mount` or `s3_object` resource, it is not. The opening message goes in the `initial_events` of the Create Session request (`POST /anthropic/v1/sessions`). If the sandbox does not start, the session is still created, and the messages the session accepted in `initial_events` are kept. They should therefore not be sent again. Lucía removes the step that resends accepted messages after a sandbox failure in these S3-backed sessions.